**New to this: in a Compliance API remote session there's a `user` entry full of tool output that nobody typed. How are tool calls laid out?**

For some products, the Compliance API returns a remote session as the messages of the user's chat, and such a session can hold the assistant's tool calls whether or not the user saw them. The call is an `assistant` entry with `tool_use` blocks. Its arguments are the ones the assistant asked for, before any change the user made.

What you found is the result: a `user` entry with `tool_result` blocks and `sent_by_user_id` null. Be aware that results can include sensitive data and other people's messages.